The **PDB** option under **Download** in Claude Science's protein viewer converts a protein's `.cif` file into PDB format. It applies to a `.cif` file that Claude sent in the chat: open the file on a computer, select **Download**, then select **PDB**. Conversion works for structures of up to 35,000 atoms, and it needs Claude Science added on a paid plan.